An engineer at a small startup has been told to pick one language model as the main engine for a text-heavy product. He has several candidates and asks which criteria another company in a similar position used to decide.

Anthropic's case study on Lex, an AI-powered writing platform, describes both a method and a result. The method was experimentation: Lex tried various large language models before committing. The result was that Lex chose Claude as its primary AI model, for three reasons: tone, cost and quality of output.

Founder Nathan Baschez spoke to these reasons. On tone, he described Claude's output as more natural and human-like. On cost, he noted a 50% reduction from a competitive model that Lex had previously used. The engineer can run his own trials and compare his candidates on the same three criteria.